`small-business/shared/personal-data.md`, in Anthropic's small-business plugin, explains what to do when a tool result carries a never-reproduced field such as a date of birth or a full card number. The field is read for the step that needs it and then dropped. It is not copied into working notes, not echoed back to confirm, and not left in a rendered page. The file notes that Gusto and QuickBooks Payroll employee payloads carry dates of birth, SSN flags and home addresses, and that a vendor or card record carries the full number.